Corrupted JSON-RPC messages in a Rust MCP (Model Context Protocol) server that uses the STDIO transport can come from a single stray debug line. Any write to standard output mixes with the protocol traffic and leaves the server broken. The Rust macros to look for are `print!()` and `println!()`, since stdout is their destination. Keep both out of a STDIO server entirely and send diagnostic text to stderr or to files.